**My handler looks for a tool call named "browser" and never finds one. How do browser use calls show up in a Claude API response?**

The word `browser` appears in `toolset_name`, not in `name`. When Claude calls the browser use tool (`browser_toolset_20260801`), the Messages API response ends with `stop_reason: "tool_use"` and contains one or more `tool_use` blocks. In each block, `name` holds the member tool, meaning the individual action such as `navigate` or `read_page`, and `"toolset_name": "browser"` marks the toolset that it belongs to:

```json
{
  "type": "tool_use",
  "id": "toolu_01NRLabsLyVHZPKxbKvkfSMn",
  "name": "navigate",
  "toolset_name": "browser",
  "input": { "url": "https://example.com/docs" }
}
```

Match on `toolset_name` to recognize a browser call, then dispatch on `name`. One response can carry several blocks, so handle all of them.